**Q: Am I right that the S&P Global earnings-preview-beta skill gives me one HTML file, not a folder of stylesheets and assets?**

Yes. The report from the earnings-preview-beta skill, part of the S&P Global plugin in Anthropic's anthropics/financial-services repository, is a single self-contained HTML file. Its CSS is embedded, so there are no external stylesheets to keep beside it. The charting code does come from outside the file: Chart.js, the library that draws the interactive charts, is loaded from a CDN (content delivery network). Print-friendly styles are defined in an `@media print` block, and the layout is responsive so that it works on screens and on paper. The target length is 4-5 printed pages.